**Is the Langfuse plugin for Claude Code just a way to look up Langfuse docs?**

No, documentation lookup is one of five kinds of task that the plugin's skills cover. Langfuse is an open-source LLM engineering platform, and its Claude Code plugin has skills for:

1. Setting up tracing and observability in LLM applications.
2. Migrating hardcoded prompts into Langfuse's managed prompt system.
3. Querying traces and datasets via the Langfuse CLI (command-line interface).
4. Configuring CI/CD experiment gates for automated regression checks.
5. Looking up Langfuse documentation, SDK usage and integration guides.

So the plugin also helps with setup, migration, querying and pipeline work.